**Q: I opened the Usage page in Claude's settings and see "Current session" and "Weekly limits." What's each one telling me?**

Both sit in the **Plan usage limits** section at the top of **Settings > Usage**, which Pro, Max, Ultra, Team and seat-based Enterprise users can check for progress toward their session and weekly limits. **Current session** shows how much of your plan's five-hour session limit you've used so far and how much time remains in the session. **Weekly limits** tells you when your plan's weekly usage limit resets, for all models, and for Fable if your plan includes it. Verified accounts on the Ultra plan won't see a five-hour session limit.